**Q: Where's the file that tells Claude for Desktop about my MCP servers? I can't find it on my machine.**

Claude for Desktop reads its Model Context Protocol server configuration from `claude_desktop_config.json`. If the file doesn't exist yet, create it yourself. Its location depends on the operating system:

- macOS: `~/Library/Application Support/Claude/claude_desktop_config.json`
- Linux: `~/.config/Claude/claude_desktop_config.json`
- Windows: `$env:AppData\Claude\claude_desktop_config.json`

Open it in a text editor. With VS Code installed, this command opens it on macOS, where the space in the path is escaped:

```bash
code ~/Library/Application\ Support/Claude/claude_desktop_config.json
```

In PowerShell on Windows, the equivalent is `code $env:AppData\Claude\claude_desktop_config.json`.